The breach/cure notice skeleton is one of the soft templates that the `/demand-draft` skill, in the litigation-legal plugin of Anthropic's claude-for-legal repository, uses when no seed doc is provided. It starts by identifying the parties and the agreement, including its effective date. It then states the obligation allegedly breached, by contract section and in plain language, and the breach itself, with specific facts, dates and available evidence. The cure part says what specifically would cure the breach and gives a cure period, taken from the contract or otherwise reasonable. Consequences of failure to cure (termination, damages, contract remedies), preservation of rights and a signature block follow.